**Loading history into a fresh pipeline**

*Incremental ingestion from the Claude Compliance API Activity Feed works, but I also need the earlier events. Can I reuse my `before_id` logic?*

A backfill uses the other cursor pair. Persist `last_id` from the response and pass it as `after_id` on the next request to `GET /v1/compliance/activities`.

| Job | Persist | Send as |
| --- | --- | --- |
| Incremental read (activities newer than the cursor) | `first_id` | `before_id` |
| Backfill (the opposite direction) | `last_id` | `after_id` |

History has limits. Activities are retained for 6 years, and recording begins when the Compliance API is first enabled for your organization. Access Transparency events are the exception: enrolled organizations may see some from before enablement.